Getting a different model involved once an agent's turn has been refused is something a developer's server can handle, provided the deployment is self-hosted Claude Managed Agents. There, the server can make the request for a fallback model (a model able to take over declined work) for the developer. A team planning how its self-hosted agents deal with safety classifier refusals should look for this capability under the name Model fallback.